A chief operating officer looks at the headcount behind the company's paid advertising and asks whether a smaller group could run it without results slipping. Anthropic's case study on Advolve, a company that uses Claude to orchestrate its digital marketing platform, describes what happened for Advolve's clients. Operations that had previously needed large teams ran efficiently with lean staffs on the platform. Those lean staffs also maintained human-level performance, according to the case study. The case study, which also covers Advolve's own business growth, calls the transformation for clients "even more dramatic." It describes the teams simply as large before and lean afterward, and the claim belongs to Anthropic's case study.